# Three containers and the files that each one sees in a Claude Enterprise MCP tunnel

Anthropic's reference `docker-compose.yaml` for an MCP tunnel in Claude Enterprise defines three services on a Linux host. They differ most in what they mount.

| Service | Image | Mounts |
| --- | --- | --- |
| `setup` | `PROXY_IMAGE` | `./data:/data` |
| `mcp-proxy` | `PROXY_IMAGE` | `./config/mcp-proxy.yaml`, `./data/tls.crt`, `./data/tls.key`, all read-only |
| `tunnel-client` | `TUNNEL_CLIENT_IMAGE` | `./config/tunnel-client.yaml`, `./data/connect-token`, both read-only |

Only `setup` receives the entire data directory. It belongs to the `setup` profile, sets its entrypoint to `/setup`, and takes this command:

```text
init --api-url=https://api.anthropic.com --output=dir:/data --transport=relay --tunnel-id=${TUNNEL_ID:?} --tunnel-domain=${TUNNEL_DOMAIN:?} --skip-token --register-ca
```

The setup component can create a certificate authority (CA) and a server certificate, and it can add the CA with an Owner's setup token through the tunnel certificate API, which is in beta.

The proxy uses the same image with much narrower access. Its arguments are `-config=/etc/mcp-gateway/config.yaml` and `-tunnel-domain=${TUNNEL_DOMAIN:?}`. Its three files are mounted individually because the CA key and the connect token must stay unreadable to it, so no further part of `data` may be added.

The client is the service that holds the connect token, which appears inside its container at `/etc/tunnel-client/connect-token`. It runs `connect --config=/etc/tunnel-client/config.yaml` and reads `TUNNEL_ID` from its environment.

All three services inherit one hardening block. Under it, each container runs as `65532:65532` with `read_only: true`, sets `no-new-privileges:true` in `security_opt`, drops `ALL` capabilities through `cap_drop`, and uses the log options `max-size: "10m"` and `max-file: "3"`.